The `jurisdiction` argument of `find_standard_statement` names the U.S. state, and the `k12-lesson-plan-creation` skill in Anthropic's k12-teacher-skills repository makes it required for Social Studies lessons. The call passes both of these:

```
academicSubject="Social Studies"
jurisdiction="<state>"
```

The skill's stated reason is that, in the Learning Commons Knowledge Graph, Social Studies standards live only under the state and never under `Multi-State`.